`spiffe://<trust-domain>/host/<hostname>/<service>` is a common SPIFFE ID scheme for workloads on virtual machines and bare-metal hosts. Another common one, `spiffe://<trust-domain>/ns/<namespace>/sa/<service-account>`, is what the `ClusterSPIFFEID` resource in spire-controller-manager emits by default. Neither is mandatory, because path conventions are defined by the operator. When writing an Anthropic federation rule so that SPIFFE workloads can call the Claude API through Workload Identity Federation, base `subject_prefix` on the scheme found in your own registration entries.